**`bedrock-mantle.<region>.api.aws`**

`bedrock-mantle.<region>.api.aws` is the host that Claude Desktop on 3P (Claude Desktop configured for third-party inference) contacts when its provider is Bedrock Mantle, the Anthropic-native API surface of Amazon Bedrock. If `inferenceBedrockBaseUrl` is set, the app reaches the host in that value instead. The host appears automatically in the **Egress** section of the in-app configuration window. No FIPS endpoint variant exists for the `.api.aws` zone.